The FDA clinical protocol template in Anthropic's clinical-trial-protocol skill instructs protocol writers to describe the procedures for reporting adverse events (AEs) and serious adverse events (SAEs), including timeframes. Further details go in a manual of procedures (MOP) or standard operating procedure (SOP). Those details include a description and a flow chart of when events are reported to oversight and regulatory groups, which study staff complete and sign off on the reports, and who receives notification. Example oversight groups are a Data and Safety Monitoring Board, a safety monitoring committee and an independent safety monitor.